`is_error`, `toolset_name` and a fixed sentence are the required contents of the reply to a skipped call in Claude's browser use tool. A call is skipped when an earlier call of the same turn failed. `is_error` is true, `toolset_name` is the one on the skipped call, and the text must match exactly. In a Python loop over the beta browser toolset with no tool runner, the three appear as:

```python
"toolset_name": call.toolset_name,
"content": "Not executed: an earlier action in this turn failed.",
"is_error": True,
```